# Agent teams alongside Code Mode: v2.1.326

Version v2.1.326 or later is what you update to when you want agent teams to stay on while using Claude Code's experimental Code Mode, where Claude makes tool calls from JavaScript. If you can't or don't want to update, the other way forward is to unset `CLAUDE_CODE_EXPERIMENTAL_AGENT_TEAMS` and launch again. The conflict appears near the top of the session and in `/status` as `it can't be used together with agent teams yet`.